The new items in Claude Haiku 5.5, relative to Claude Haiku 4.5, are four: adaptive thinking with the `effort` parameter, a larger context window and output limit, the browser use tool, and safety classifiers that can decline a request. Setting `effort` is optional. The bigger limits and the browser use tool need no action, although thinking tokens count toward `max_tokens` and long prompts are billed at higher prices. The safety classifiers alone require client changes, starting with handling `stop_reason: "refusal"`.